**What "Yes, and don't ask again" writes for a command prefix**

"Yes, and don't ask again" is an option in the Claude Code permission dialog. When you select it for a Bash command prefix, the dialog writes the rule with a space before the trailing wildcard and not with the `:*` suffix. The two notations match the same commands, so `Bash(ls:*)` remains a valid equivalent that you can write yourself.

```
Bash(ls *)
```